**Runbook: first Claude Fable request for an end customer who declined EFS (Amazon Bedrock, Python)**

Use this runbook when your company serves Claude to end customers through Amazon Bedrock and one of them won't use Enterprise Frontier Safeguards (EFS), the feature that keeps retained prompts and responses in customer-controlled storage.

1. **Create a user profile.** The profile identifies the end customer to Anthropic, and declining EFS doesn't remove the need for one. Create it with no attestation.

2. **List the Regions that you use.** Claude Fable models and Claude Opus 5.6 can be served to non-EFS end customers once your account's retention mode is `aws_review`, and that setting is required Region by Region.

3. **Set the mode.** Run the following for `us-east-1`, then again with each other Region on your list as the `--region` value:

```bash
aws bedrock put-account-data-retention --mode aws_review --region us-east-1
```

4. **Send the request with no project.** If you know Claude Platform, don't look for a "workspace without EFS" here. Its Bedrock counterpart is a request that leaves the project out. With the Anthropic Python SDK and its Bedrock package:

```python
from anthropic import AnthropicBedrock

client = AnthropicBedrock(aws_region="us-east-1")

message = client.messages.create(
    model="us.anthropic.claude-fable-5-2",
    max_tokens=128,
    messages=[{"role": "user", "content": "Hello"}],
    user_profile_id="uprof_011CZkZCu8hGbp5mYRQgUmz9",
)

print(message.content)
```

The call passes `user_profile_id` and omits the `X-Amzn-Bedrock-ProjectIdentifier` header, which this client uses to name a project on EFS requests. Keep that header in the code path for EFS end customers, because a request with no project can be served without EFS and with no error.